**`updated_at`, `updatedAt`, `UpdatedAt`: not an EFS signal**

`updated_at` goes by `updatedAt` in the Java and PHP SDKs and `UpdatedAt` in C# and Go, and under every spelling it has the same limit on a Claude Platform user profile. A change in the customer's Enterprise Frontier Safeguards (EFS) status doesn't always update it. An old value therefore doesn't prove that the status held still, and the field can't show a platform which customers to check again. The status itself is in `programs.efs`, read by retrieving the profile with `GET /v1/user_profiles/{id}`.